After an account-wide switch to the retention mode `none` on `bedrock-mantle`, some Amazon Bedrock projects can still be running under a different mode. Completing zero data retention (ZDR) setup for end customers includes finding every project that has a mode of its own and updating it as well. The extra work comes from a precedence rule on this endpoint: a mode set on a project wins over the account's mode.